"Every time I get the bureaus lined up, somebody changes it back." That was the complaint from Tomasz, a tenant administrator for a city whose bureaus are separate organizations in one Claude for Government tenant. He wanted one product setting to stay the same everywhere so his help desk could give one answer to everyone who called, and reminders in the monthly meeting hadn't worked.

Claude for Government handles this with locks on the tenant-level Config page. A tenant administrator can lock a setting there, and organizations in the tenant then can't change it. Tomasz goes to the tenant view of the admin portal, opens **Settings > Config**, and locks the setting in question. That page also offers a preview of how a change would affect each organization, which he can use to check the impact on the bureaus.